Students should be able to tell from the words on a worksheet what each space is for. An unlabeled blank does not meet that standard, so each place to write carries a label naming what belongs there. A drawn element such as a number line is not left to explain itself, and its task is spelled out in words. Claude is held to both points by the accessibility rule of `k12-lesson-differentiation`, a lesson-tiering skill in Anthropic's `anthropics/k12-teacher-skills` GitHub repository.